The owner of a small bakery takes cake orders at an email address on her shop's domain. She wants the same domain to open her booking page, but she worries that changing the domain's settings will stop order emails from arriving.

WeInc addresses this worry in its listing for the Domain for Anything plugin in the Claude marketplace, which states: "Email on the domain keeps working." The claim applies after the domain has been pointed at a new destination through the plugin. The process involves one change. The baker asks Claude in chat to point the domain at her booking page, WeInc issues the secure https certificate, and she adds the one DNS record that WeInc gives her at the place where she bought the domain. By WeInc's account, her order address continues to work after that.